Archiving many messages with a single click in Anthropic's email-agent demo takes a search, a loop and a count. The handler gets matches from `context.emailAPI.searchWithGmailQuery(query)`, awaits `context.archiveEmail(email.messageId)` for every match, and puts `emails.length` in its success message. The action-creator skill in claude-agent-sdk-demos calls this search, filter, apply and count sequence the Bulk Email Operation pattern.

```typescript
for (const email of emails) {
  await context.archiveEmail(email.messageId);
}
return { success: true, message: `Archived ${emails.length} emails` };
```